A backend developer has a numeric limit and a multiple-choice mode among her settings, and she doubts that anyone could test every possible value. The configuration interaction audit in the Claude Security plugin for Claude Code handles this by reducing non-boolean options to security-distinct value classes.

An enum option is reduced to its value classes. A numeric option is reduced to boundary and sentinel values such as zero, unlimited, or empty. With those classes in place, Claude builds a truth table for an enforcement point, the code location where a security check executes, showing whether enforcement runs under each assignment of options.

Claude evaluates that table exhaustively. This is practical because real guards reference few options, which keeps the table small. For the developer's service, her limit enters the table as a handful of classes and not as every number it could hold.